**Q: Is it okay to fix an obvious prompt bug first and then take the baseline for my Claude app's hill-climb?**

The baseline is a run of the unmodified app, so take it before applying the fix. Run the app across the full eval set rather than only train or only test, and use the rep count (repeated runs per prompt) that you chose. Record the result in two places: the `baseline/` directory and `_state.json`. If cost matters and the chosen reps and split push the total above the agreed budget ceiling, raise that before starting the run. Your fix can then get its own round, written directly to `vN/change.md`, and be measured against the starting point.